**Converting async calls to normal ones. I deleted the late results and now have empty user messages. Keep them?**

Drop them. When you turn async tool calls into ordinary calls in a Claude Messages API conversation, you remove each call's late results from `messages`. A late result is a `tool_result` that follows an earlier result of the same call. Any `user` message left empty by that removal should be removed too.

Then check the end of the array. If the dropped message was the last one, `messages` may now end with a response from Claude. In that case, add a `user` message after it. Do this cleanup after replacing each call's first result with one final result, so the output that Claude should keep stays in the conversation.